**Q: Quick check: with /client-comms-log I get to see the entry before it's saved, correct?**

Correct. The /client-comms-log skill in Anthropic's legal-clinic plugin (repository anthropics/claude-for-legal) tells Claude to show the user the formatted entry and ask for confirmation before writing it to the case's communications log. This step belongs to `--add` mode, the default mode for logging a new client contact. The skill gives its reasoning in one sentence: "Clinic records should be reviewed before they're written, not after." The log is append-only, and the skill does not edit past entries, so an error found later is handled by writing a new entry that references and corrects the wrong one.